**Leaving `system` out until the final turn**

Omitting the system prompt on early requests and sending one on the last changes the content before earlier thinking blocks, which is how a Python test triggers prefix check failures on `claude-opus-5-6`. `anthropic.omit` leaves the field out, and `"drop_block"` makes the Claude API list dropped blocks. The beta is passed through the Anthropic Python SDK method `client.beta.messages.create`.

```python
import anthropic

client = anthropic.Anthropic()
user_turns = [
    "How many primes below 300 end in 7?",
    "How many end in 3?",
    "How many end in 9?",
]
messages = []
for turn, user_turn in enumerate(user_turns, start=1):
    messages.append({"role": "user", "content": user_turn})
    response = client.beta.messages.create(
        model="claude-opus-5-6",
        max_tokens=16000,
        thinking={
            "type": "adaptive",
            "block_binding": {"prefix_mismatch_behavior": "drop_block"},
        },
        system="Answer briefly." if turn == len(user_turns) else anthropic.omit,
        messages=messages,
        betas=["thinking-binding-controls-2026-08-01"],
    )
    messages.append({"role": "assistant", "content": response.content})
    entries = response.input_transformations or []
    for entry in entries:
        if entry.type == "thinking_dropped":
            print(entry.type, entry.path, entry.reason)
```